Zoom Canvas gives Claude several organizing and sharing abilities when the two are connected, according to the Zoom Canvas listing on the Claude marketplace. The listing names five of them: managing data tables, organizing files and pages, adding collaborators, adjusting sharing permissions and transferring ownership. It presents these as things Claude can do in addition to drafting and editing documents.